`fallback_credit_token` arrives late in a streamed Claude response: on a refusal under the fallback credit beta, it comes in the final `message_delta` event, together with `fallback_has_prefill_claim`. The token is what a retry on a fallback model redeems. On some cloud platforms, `fallback_has_prefill_claim` can be missing although the token has a value. If the retry is itself refused, that second refusal can supply a new token.